**Predicting when a C# beta type starts with `Beta`**

Ask whether the type represents a message or a block. If it does, and the call goes through `client.Beta.Messages.*` in Anthropic 13.1.0 for C#, expect a `Beta` prefix. A user turn is `BetaUserMessageParam`, the Claude API reply is `BetaMessage`, a tool call is `BetaToolUseBlock`, and all request-side block param types are prefixed as well. Helper unions such as `Tool` and `ContentBlock` fall outside this pattern, as do `MessageCreateParams` and `Effort`. The namespace to import is `Anthropic.Models.Beta.Messages`.

```csharp
using Anthropic.Models.Beta.Messages;

messages.Add(new BetaAssistantMessageParam
{
    Content = resp.Content.Select(b => new BetaContentBlockParam(b.Json)).ToList()
});
```